**How to turn model training off (or back on) for a Claude consumer account**

These steps are for accounts on Claude's consumer plans, such as Free, Pro and Max. The toggle you are looking for is called "Help Improve Claude," and it decides whether Anthropic may use your data for model training. You will find it under Settings, on the Privacy page.

On a computer, in the desktop or browser interface:

1. In the settings menu, select your name and click the drop-down button.
2. Choose Settings.
3. Choose Privacy.
4. Find "Help Improve Claude" and click the button beneath it to switch it off or on.

On a mobile device:

1. In the settings menu, select your name.
2. Choose Settings.
3. Choose Privacy.
4. Under "Help Improve Claude," click the button to switch it off or on.

The two paths are nearly identical. The only difference is the drop-down button, which appears in the first step on desktop and browser but is not part of the mobile steps.

Once the toggle is off, Anthropic does not use any new chats or coding sessions you have with Claude for future model training. One exception remains: if Anthropic's safety classifiers flag a conversation, it may still be used for trust and safety purposes even with the setting switched off.